**Could someone give me the full checklist for removing a user profile that has workspaces attached, and the access I need on Claude Platform?**

The workspace steps use the Admin API, so you need admin access. Archiving is also possible in the Claude Console.

1. List your workspaces, read every page, and note each one whose `user_profile_id` is the profile's ID. On Claude Platform on AWS, repeat this for each AWS account and region you use.
2. Retrieve what you still need from those workspaces and delete what you have to erase. After archiving, you can't download or delete files or message batch results.
3. Archive each workspace. This is irreversible and stops all requests through it.
4. Delete the user profile, sending the request through a workspace that isn't archived.